**`user.tool_confirmation` has no timeout to fall back on (Claude Managed Agents)**

`user.tool_confirmation` is the event with which a client answers a paused tool call in Claude Managed Agents. It is owed for every tool-use event whose `evaluated_permission` field is `ask`, and it should be sent when that event arrives on the session's stream. Skipping it does not let the call lapse after some interval. A call left without an answer stays paused indefinitely, so runtime code needs a handler that covers each such event.